**My notes say Claude Code gets the results of a background task with the `TaskOutput` tool. Should my instructions keep pointing Claude at that tool?**

Your notes predate a change. Claude Code 2.1.83, released March 25, 2026, deprecated the `TaskOutput` tool. The approach it favored instead was the `Read` tool, used on the background task's output file path. If you have prompts or instructions that name `TaskOutput`, rewrite them so that Claude runs `Read` on the output file path of the background task it wants to inspect.